Waiting on a response can make filing a fresh ticket look like the fastest move, but for Claude and Console users it usually has the opposite effect, because a duplicate request must be re-triaged. Support is asynchronous, and response times vary by plan and by the severity of the issue. Anyone who has not heard back should follow up inside the existing Anthropic support conversation instead of starting a new one.